The use-case-triage skill in Anthropic's ai-governance-legal plugin (claude-for-legal repository) has a default for proposed AI use cases with no match in the team's use case registry: CONDITIONAL, pending an AI impact assessment (AIA). The skill tells Claude to state that the use case is not yet in the registry, give its preliminary read on risk and route the user to the impact assessment. Claude also says it will add the use case to the registry once classification is settled.